Samir works the front desk at a driving school. He needs to look up a student's contact record in GoHighLevel and check an invoice, and neither task has anything to do with the sales board. He would also like to know what else Claude can reach there.

The Sales Pipeline for GoHighLevel plugin from MakeBox has a skill for requests outside deals, called `more-gohighlevel-tools`. It reads or changes any part of GoHighLevel other than deals, and it can show everything MakeBox can do there. Its description says to use it when no other installed skill fits. The plugin's other five skills all concern deals and the pipeline, so Samir's contact and invoice questions fall to this one. The plugin's listing names both contacts and invoices among the areas covered by its more than 700 actions.